A research lab manager is tidying the skills that his group shares. One has a three-word summary. Another has a summary that runs for a full screen and repeats half the instructions. He wants a sensible length to give everyone.

In Agent Skills, the usual right size for the `description` field in `SKILL.md` is between a few sentences and a short paragraph. It needs enough room to cover the skill's scope. It also needs restraint, because agents load every available skill's description at startup, and long ones bloat the context when many skills are installed. There is a firm ceiling as well: the Agent Skills specification enforces a hard limit of 1024 characters. The manager should expand the three-word version to state its scope, and cut the long one to a short paragraph within 1024 characters.